**Q: Do I have to build a container image for the `hello-mcp` test server used with MCP tunnels on Kubernetes?**

No build is needed. The sample Deployment runs `python:3.13-slim`, mounts `hello_server.py` from the `hello-mcp-src` ConfigMap at `/app`, and installs the `mcp` package at startup with `pip install --quiet mcp && python /app/hello_server.py`. The Python file is:

```python
from mcp.server import MCPServer

mcp = MCPServer("hello-server")


@mcp.tool()
def hello(name: str = "world") -> str:
    """Say hello to someone."""
    return f"Hello, {name}!"


if __name__ == "__main__":
    mcp.run(transport="streamable-http", host="0.0.0.0", port=9000, stateless_http=True)
```

It exposes one tool, `hello`, over streamable HTTP on port 9000. It exists for testing a Helm install of Claude Platform MCP tunnels, which are in research preview.